Leaders from some of the world's largest organizations shared how they were scaling AI adoption at an Anthropic event called "The Briefing: Enterprise Agents". One conversation there looked at Epic's AI deployment, the surprises the healthcare technology company had met, and the outlook for healthcare in 2026. The interviewer was Jonathan Dahlberg, who heads Anthropic's applied AI team, and the Epic executive answering was its SVP of R&D, Seth Hain.